There are limits to what Anthropic can do for a Claude Managed Agents sandbox once a customer hosts it. In that arrangement the customer is the owner of trust boundaries, of egress, of hardening and of custody over keys. The arrangement is named a self-hosted sandbox. It makes use of `ANTHROPIC_ENVIRONMENT_KEY`, and the declaration that turns it on sets the config type to `self_hosted`:

```
config: {type: self_hosted}
```